# How to run a sandboxed `query()` in the Python Agent SDK

1. **Write the settings as a dict.** The Python Agent SDK takes sandbox configuration through the `sandbox` option of `ClaudeAgentOptions`. Begin with `"enabled": True`.

2. **Decide on Bash approval.** Add `"autoAllowBashIfSandboxed": True` if Bash commands should be approved automatically while the sandbox is enabled. On Python SDK v0.2.182 or later, omitting the key means `False`.

3. **Protect files from writes.** Under `"filesystem"`, put the absolute path of each file that sandboxed commands must not write in the `denyWrite` list.

4. **Stop when the sandbox can't start.** With `"failIfUnavailable": True`, a failed startup check makes `query()` raise `ResultError`, so commands do not fall back to running unsandboxed.

5. **Catch the error.** Surround the `async for` loop with `try`, and read the exception's `errors` list for the reason. Catching `ResultError` requires Python Agent SDK 0.2.140 or later.

```python
import asyncio

from claude_agent_sdk import query, ClaudeAgentOptions, ResultError

sandbox_settings = {
    "enabled": True,
    "autoAllowBashIfSandboxed": True,
    "failIfUnavailable": True,
    "network": {"allowLocalBinding": True},
    "filesystem": {"denyWrite": ["/home/user/project/.env"]},
}


async def main():
    try:
        async for message in query(
            prompt="Build and test my project",
            options=ClaudeAgentOptions(sandbox=sandbox_settings),
        ):
            print(message)
    except ResultError as e:
        print(f"Session ended with an error: {e}")
        print(e.errors)


asyncio.run(main())
```

The `allowLocalBinding` entry under `network` lets processes such as dev servers listen on ports and connect to localhost on macOS.